Every Monday a venture associate revisits the same stored queries, some about companies, some about people and some about investors. He would like to reach them from Claude.

Harmonic, a Claude marketplace listing on claude.com, gives access to saved searches. The tool `list_saved_searches` is joined by three pairs, one pair each for companies, people and investors:

```
list_saved_searches

get_saved_search_companies_results
get_saved_search_companies_net_new

get_saved_search_people_results
get_saved_search_people_net_new

get_saved_search_investors_results
get_saved_search_investors_net_new
```

Each pair follows one pattern: a tool ending in `_results` and a tool ending in `_net_new`. That makes seven saved-search tools in the Harmonic listing, and all three of the associate's subject types are covered. He adds Harmonic through the "Add to Claude" link at claude.com/marketplace/plugins/harmonic.